**An empty success response fails the subscription**

Wei's new webhook endpoint returns an empty `200` to everything, yet subscribing to an MCP server's events fails with `CallbackEndpointError` and `data.reason: "challenge_failed"`.

The endpoint missed the verification handshake of the MCP Events extension (SEP-3415, 2026-10-05). Before activating delivery to an unverified `(principal, url)` pair, meaning the authorized identity and the callback URL, the server POSTs a signed envelope with a single-use, short-lived nonce:

```json
{"type":"verification","challenge":"<nonce>"}
```

The endpoint verifies the signature and echoes the nonce in a `2xx` body:

```json
{"challenge":"<nonce>"}
```

The server activates delivery only on a constant-time match. On a first subscribe, Wei's receiver has not yet been given the subscription `id`, so it checks the signature against registered secrets not yet associated with an `id` and echoes only if one verifies.